**Q: Any real-world numbers on how much faster projects go with AI coding agents?**

One example comes from Augment Code, a company that uses Claude on Google Cloud's Vertex AI. Augment Code documented an enterprise customer finishing a project in two weeks. That customer's CTO had estimated the same project would require four to eight months with traditional development. Anthropic cites the case in its article on the key benefits of agentic coding, where AI agents execute whole development tasks autonomously, to support its claim that the speed gains extend far beyond typing assistance. The figure describes a single customer's project, and the four-to-eight-month baseline is the CTO's estimate.